**Sizing up an expected gain before buying a full run**

A team about to migrate its Claude app to a new model, or to add a tool, usually has some improvement in mind. Whether an eval can reveal that improvement depends on how much its scores move by chance. So the size of the expected change should be compared with that chance variation before any money goes into the full run. The number to compare against is the noise floor of the pilot, the first trial run of the eval.